**`mcp_toolset` in Claude Managed Agents**

`mcp_toolset` is the tool type that enables the tools of a Model Context Protocol (MCP) server for a Claude Managed Agents agent. It works together with an entry in `mcp_servers`: the toolset's `mcp_server_name` must match the `name` given to that server. Both are passed to `client.beta.agents.create` in the Python SDK. In this example, `default_config` turns the server's tools on and sets their permission policy to `always_allow`.

```python
from anthropic import Anthropic

client = Anthropic()
agent = client.beta.agents.create(
    name="cookbook-operate",
    model="claude-sonnet-5-5",
    system="You navigate GitHub repositories on behalf of the logged-in user.",
    mcp_servers=[
        {"type": "url", "name": "github", "url": "https://api.githubcopilot.com/mcp/"}
    ],
    tools=[
        {
            "type": "mcp_toolset",
            "mcp_server_name": "github",
            "default_config": {
                "enabled": True,
                "permission_policy": {"type": "always_allow"},
            },
        }
    ],
)
```